**Q: I'm assuming any edit to a skill managed by `anthropic_beta_skill` just publishes a new version, including renaming it. Correct?**

Only partly. In the Anthropic Terraform provider, the `anthropic_beta_skill` resource manages a Claude skill, a directory of files with a `SKILL.md` at its root. Changing a file publishes a new version of that skill, so editing the text of `sql-style/conventions.md`, for instance, gives you a new version of the same skill.

Renaming works differently. When you change the `name` in `SKILL.md` together with its directory, Terraform replaces the skill. Replacement deletes every published version, and Terraform refuses to do it while the resource's `deletion_protection` setting is `true`, which is its default.